A cookbook editor's agent converts 200 recipes to a new layout. It asks whether to use metric or imperial units, a fair question, and then idles although headings and photo captions could proceed. The developer considered banning questions altogether.

Anthropic's "Finishing work" system prompt for Claude Fable 5.2 takes a narrower approach, keeping questions while removing the idling:

```text
While status notes are welcome, as is clarifying with the user on open decisions, carry on with work that does not depend on the user's answer without unnecessary stops.

If you notice yourself inviting the user to redirect you or offering to wait, instead proceed on the next part of the task.
```

The units question stays open while independent work continues. The prompt also sets a limit, stating that it does not override the need for confirmation on risky or destructive actions, such as deleting the original files.